Two paralegals at the same firm compare screens. Dana's new Claude chats begin at the effort level the admin announced, while Theo's begin lower, and he can't raise his as far as she can.

Theo most likely has a custom role with its own effort cap, a limit on the effort level he can select. In a Claude Enterprise organization, members may change the effort level for any conversation, but only within the organization's effort cap for that model and any cap that their custom role sets. When the default effort level is above a cap that applies to a member, that member's conversations start at the highest level they're allowed. Theo is therefore already starting at his maximum. His admin would look at the cap on his role to see why.